Yuki's alerting tool emits JSON with fields such as severity and service. She plans to forward it when starting a saved Claude Code job and expects each field to arrive as a separate, parsed variable.

The experimental Claude Code routine fire endpoint works differently. It starts a run of a routine (a saved prompt, repositories, and connectors in Claude Code on the web), and its `text` field is freeform text that is not parsed. JSON or any other structured payload placed there reaches the routine as a literal string:

```json
{"text": "{\"severity\": \"high\", \"service\": \"checkout\"}"}
```

The routine gets those characters as written, alongside its saved prompt. Moving `severity` to the top level of the body would not help, because unknown fields are ignored. Yuki can send the escaped JSON string or a plain sentence, within 65,536 characters.